A developer who has an error message, or who can describe a problem in words, can pass that text straight into a structured debugging session in Anthropic's Engineering plugin from the knowledge-work-plugins repository. The text goes after the command name, in the place marked `$ARGUMENTS`. For example:

```
/debug something broke after the deploy
```

The general form of this call is `/debug $ARGUMENTS`, which invokes the plugin's debug skill.